# Code review: a history cleaner for the beta Messages API

The change under review adds a Python helper that tidies `messages` before each call to the beta Messages API (`POST /v1/messages`):

```python
def tidy(messages):
    out = []
    for m in messages:
        if m["role"] == "system":
            continue
        if m["role"] == "assistant" and isinstance(m["content"], list):
            blocks = [b for b in m["content"] if b["type"] != "fallback"]
            m = {**m, "content": blocks}
        out.append(m)
    return out
```

**Comment 1: do not strip system messages.** The beta `messages` array accepts `role: "system"` as well as `user` and `assistant`. Such a message may hold a string or an array of text, tool addition and tool removal blocks, so discarding it can discard tool changes too. If the aim is to expire a reminder, set `clear_at: "next_user_message"` on it; the field is allowed only on system messages. The text then renders only for the user turn it follows. Once a later user message exists the model stops seeing it, but the message should still be sent unchanged. The default, `"never"`, shows it on every request that includes it.

**Comment 2: keep `fallback` blocks where they were.** Each has `type: "fallback"` plus `from` and `to` objects identifying a hop by `model`. Its optional `trigger` needs no cleanup, because the server accepts any object or `null` and ignores it. Removing the block can get the request rejected when thinking runs flank it.

**Comment 3: the required filter is missing.** Some blocks located before the turn's final `fallback` block must be left out; the refusals and fallback guide identifies which to keep. For every `tool_use` block omitted this way, the helper must send no `tool_result`.